Mid-conversation system messages let a Claude API application change its instructions after a conversation has started. They are messages with `role: "system"`, and `clear_at` is the other identifier that goes with them. The feature matters on preserved-thinking models such as Claude Fable 5.1, where the top-level `system` prompt is part of what each `thinking` block's `signature` records, so re-rendering that prompt between requests counts as an edit to the conversation.